**Q: We have style guides and pitch decks but no call transcripts at all. What changes in the guidelines that the Brand Voice plugin produces?**

Two things change, according to the guideline template in Tribe AI's Brand Voice plugin for Claude Cowork. First, when transcript data is unavailable, two sections are omitted: "Language That Works," which holds top phrases, engaging questions and objection handling patterns, and "Language to Avoid," which lists anti-patterns. Second, when only documents are available and there are no transcripts, that fact is to be noted in the metadata. The metadata is the "Generation Metadata" block near the top of the guidelines, which includes fields such as "Documents processed" and "Conversations analyzed."